Hana's company uses Claude Platform on AWS, and she is wiring up a Python agent that fixes crashes in internal scripts. She copied a teammate's settings, which contain `CLAUDE_CODE_USE_BEDROCK=1`, on the assumption that one AWS switch covers every AWS route.

The Claude Agent SDK lists Claude Platform on AWS as a provider of its own, separate from Amazon Bedrock, and the variable she copied selects Bedrock. For Claude Platform on AWS, she sets two environment variables, `CLAUDE_CODE_USE_ANTHROPIC_AWS=1` and `ANTHROPIC_AWS_WORKSPACE_ID`, and then configures AWS credentials. On macOS or Linux, with her own value in place of the placeholder, that is:

```bash
export CLAUDE_CODE_USE_ANTHROPIC_AWS=1
export ANTHROPIC_AWS_WORKSPACE_ID=your-workspace-id
```

Both routes rely on AWS credentials, but this one pairs its switch with a workspace ID. The Claude Platform on AWS setup guide covers the remaining details.